Camille, an account executive, asks Claude in Slack to do a task using a tool she linked to her own claude.ai account, and she has allowed that access. Claude declines. Her thread runs on a Sonnet model, so she doesn't connect the refusal to her administrator's recent decision to switch off Claude Opus 5.

The two are linked. In Claude Tag, tasks that use a member's personal connectors, the ones set up in that person's own account, go through checks that run on Claude Opus 5. This holds whichever model the member's thread runs on. While Claude Opus 5 is off, Claude declines those tasks.

Her company is on the Enterprise plan, where Claude Opus 5 should stay turned on under **Model access** on the **Models** page at `claude.ai/admin-settings/models`, even if no channel or workspace is set to use it.